**Q: I turned on a managed identity so my Azure app can reach the Claude API, but I can't find its app registration. Which ID does Anthropic need, and where is it?**

There is no app registration to find, because a managed identity has only a service principal in Microsoft Entra ID. The value you want is the identity's **Object (principal) ID**. That GUID shows up in the issued token as both `sub` and `oid`, and your Anthropic federation rule, which matches token claims during Workload Identity Federation, matches on it.

Look on the Azure resource's **Identity** page in the portal. For a user-assigned identity, open the managed identity resource and read the ID from its **Overview** page. System-assigned and user-assigned identities both work for Claude API federation.